**No open request while waiting, and the cache can expire**

During a wait, your application leaves Claude's wait call unanswered and no request to the Claude Messages API is open. If the slow tool takes longer than the prompt cache lives, the cached prompt is gone when the result is ready. Async tools have a remedy. Ahead of expiry, take the request whose response was the wait call and submit it once more. The setting for that repeat is `max_tokens: 0`, which isn't allowed on every request.